**Picking scopes before creating a Compliance Access Key**

*I'm about to create the key. I figure `read:compliance_org_data` covers all the directory and settings calls, right?*

Not all of them. The Compliance API's organization directory and settings endpoints split across two scopes on the Compliance Access Key:

- `read:compliance_org_data` is the default requirement, covering calls such as listing organizations and reading an organization's effective settings.
- `read:compliance_user_data` is required instead for the user, user-preference, and group-member endpoints.

A job that only lists organizations and reads settings works with the first scope. A job that also lists an organization's users or the members of a group needs the second scope too. If you plan to enumerate the directory, create the key with both scopes.